A skill often has more documentation than an agent needs for every task: an in-depth technical reference, a set of form templates or structured data formats, or material for one domain such as finance or law. In the Agent Skills format, such documents become separate files, for example `REFERENCE.md`, `FORMS.md`, `finance.md` and `legal.md`, which the agent reads only as needed. Their conventional location is the skill's optional `references/` directory.